**New to Claude here. I copied `{"type": "disabled"}` from our Claude Haiku 5.5 script into a Claude Sonnet 5.5 one and got this 400. What changes if I follow it?**

```text
To turn thinking off on this model, send "thinking": {"type": "between_tools"} instead of {"type": "disabled"}. The model does not think before responding. The short updates it writes between tool calls come back as thinking blocks.
```

Following it gets you what you wanted. Claude Sonnet 5.5 takes `"between_tools"` in place of `"disabled"`, and with that value it answers without thinking first. Send `"thinking": {"type": "between_tools"}` and keep effort at `high` or lower.

One difference deserves attention if your script uses tools: the brief notes that Claude Sonnet 5.5 writes between tool calls arrive as `thinking` blocks. Pass them back unchanged with the rest of the turn.